While preparing to connect GitLab, a platform engineer notices a GitLab plugin in her organization's plugin marketplace. An admin at a partner company looked in his own marketplace and found none, and now both wonder whether the setup depends on it.

It doesn't. The Claude Tag GitLab connector, which holds the access token, works without any plugin. The plugin is an optional companion: paired with the connector, it means that Claude knows how to call the GitLab API. If the marketplace includes one, as hers does, she adds it on Claude Tag's **Skills and plugins** tab at `https://claude.ai/admin-settings/claude-tag?access=plugins`. The other admin can skip that step, add the connector from the **Claude's connectors** tab, and still have Claude read projects and check pipelines through the GitLab REST API.